Half the agencies that license a slide-deck generator passed the vendor's eligibility check, and half didn't. To save setup time, a developer proposes creating one new space for those that passed and leaving the rest in the space the account started with.

Both groups need a workspace of their own. On the Claude API, Claude Platform on AWS, and Claude Models on Google Cloud (Anthropic managed), workspaces are how a company separates end customers who are eligible for zero data retention (ZDR) from those who aren't. An organization admin creates one workspace for each group.

The Default Workspace shouldn't serve either group. On the Claude API, every user whose organization role allows API access can use it. The vendor therefore ends up with two purpose-made workspaces: one with ZDR for eligible agencies, and one with 30-day retention for the others.